**What does this mean in Claude Code?**

```plaintext
MCP server "rooms" tool "install_on_tablets" sent no response or progress for 300s; aborting.
```

Your MCP tool hit the idle timeout, Claude Code's built-in time limit for MCP tools. Claude Code ends a tool call when the tool goes too long without sending either a result or a progress update, and Claude gets this error message instead of a result.

Here `300s` is 300 seconds, or five minutes, the default when Claude Code connects to the server at a URL over HTTP. For a server on your own computer, connected over stdio, the default is 30 minutes. To avoid the error, make the tool send progress updates, short messages about how far along it is, until its work is done.